**Q: Our agent delegates work to subagents, and my tool hooks end up mixing everything in one log. How can I tell whether a tool call came from a subagent? Python Agent SDK.**

Read `agent_id` and `agent_type`. In `claude-agent-sdk`, the inputs for the three tool events, `PreToolUseHookInput`, `PostToolUseHookInput` and `PostToolUseFailureHookInput`, all define these two optional string fields. `agent_id` is the subagent's identifier and `agent_type` is its type. Both are present when the hook fires inside a subagent.

Because they are `NotRequired`, use `.get()` rather than direct indexing:

```python
def origin(hook_input):
    agent_id = hook_input.get("agent_id")
    if agent_id is None:
        return "no subagent reported"
    return f"{hook_input.get('agent_type')} ({agent_id})"
```

The same helper works before a tool runs, after it succeeds and after it fails.